**Q: I've worked with retrieval systems for years, and I'd guess Anthropic's enterprise-search plugin just defaults to semantic search for everything. Correct?**

Not quite. The plugin's search-strategy skill, in anthropics/knowledge-work-plugins, chooses between two methods depending on the question.

Semantic search, which takes a natural language or descriptive query, is preferred for conceptual questions ("What do we think about..."), for questions where the exact keywords are unknown, and for exploratory queries.

Keyword search is preferred for known terms, project names and acronyms, for exact phrases the user quoted, and for filter-heavy queries that use `from:`, `in:` or `after:`. One of the skill's keyword examples for chat looks like this:

```
query: "aurora in:#engineering after:2025-01-15"
```